# Why a schema can build cleanly and still be refused: two validation stages in the Claude Java SDK

A schema for Claude structured outputs (replies shaped by a JSON schema) is checked twice when it comes from a Java class. `outputConfig(Class<T>)` validates it locally without sending a request, and the Claude API validates it again on receipt. Annotations are where the two checks can disagree.

```java
import com.fasterxml.jackson.annotation.JsonClassDescription;
import com.fasterxml.jackson.annotation.JsonPropertyDescription;
import io.swagger.v3.oas.annotations.media.ArraySchema;
import io.swagger.v3.oas.annotations.media.Schema;

@JsonClassDescription("One museum exhibition")
static class Exhibition {

    @JsonPropertyDescription("The title printed on the poster")
    public String title;

    @Schema(format = "date")
    public String openingDay;

    @ArraySchema(minItems = 1)
    public List<String> curators;
}
```

The two Jackson annotations add explanatory text. `@JsonClassDescription` describes the class as a whole, while `@JsonPropertyDescription` describes a single field or getter method.

The two Swagger Core (OpenAPI 3) annotations add constraints suited to the field's type. Each has a keyword, here `format` and `minItems`, and a value, here `"date"` and `1`.

Local validation inspects the keyword only. It rejects a constraint keyword that structured outputs doesn't support, but it leaves the value unexamined. Suppose a developer replaces `"date"` with a format that isn't supported. The keyword is still `format`, so the class might pass the local stage, and the problem can then surface as a remote error from the API. A test that merely builds the request parameters will not catch this, whereas a test that sends the request exercises the remote check.

One more rule matters when the two annotation families are mixed. If both try to set the same schema field, the Jackson annotation takes precedence over the Swagger one.